**The cold-start interview in the Regulatory Counsel Plugin**

The `regulatory-legal` plugin, also called the Regulatory Counsel Plugin, is published in the GitHub repository anthropics/claude-for-legal. The preamble of its setup skill says the plugin is "for people who track regulatory developments, assess policy gaps, and manage compliance obligations," and it points anyone outside that area to `/legal-builder-hub:related-skills-surfacer`.

Setup is handled by a skill named `cold-start-interview`. Its stated rationale starts from volume: every regulator publishes constantly, and most of it doesn't matter to a given user. The interview therefore does three things. It builds a watchlist of the regulators the user follows, it indexes the user's policy library, and it learns a materiality threshold, meaning what counts as "material" for this user. That threshold is what lets the monitor surface signal instead of noise.

The skill lays out its work for Claude in four steps:

1. Check whether a configuration already exists.
2. Interview the user. Part 0, which covers role and integrations, comes first. The watchlist questions follow: which regulators, where policies live, and what is material.
3. Connect the policy folder and index the policies.
4. Write the watchlist and materiality threshold to the configuration file.

The result is called the practice profile, and it is written to this path, with parent directories created as needed:

```
~/.claude/plugins/config/claude-for-legal/regulatory-legal/CLAUDE.md
```

Its structure comes from a template at `${CLAUDE_PLUGIN_ROOT}/CLAUDE.md`, which the skill uses as the section scaffold.